`list_mailbox_history` and `get_mailbox_profile` are two GET operations in the Zoom Mail API, according to the Mail reference of the partner-built Zoom plugin for Claude. The first lists the history of events for a mailbox and is the only operation under the History tag. The second gets the mailbox profile and is the only operation under the Mailbox tag.

```
GET /emails/mailboxes/{email}/history   list_mailbox_history
GET /emails/mailboxes/{email}/profile   get_mailbox_profile
```